**How many conformance checks count as "enough" for an MCP SEP?**

There is no target number. SEP-2484 (created 2026-03-27) defined sufficient coverage for the Model Context Protocol as a complete traceability file. That file, `sep-NNNN.yaml` in the conformance repository, has one row per normative statement in the SEP, and each row is either a check or a documented exclusion:

```yaml
sep: 1234
spec_url: https://modelcontextprotocol.io/specification/draft/section#anchor
requirements:
  - check: sep-1234-foo-present
    text: "MUST include `foo` in the response"
  - text: "MUST be rendered in a monospace font"
    excluded: "Client rendering; not observable at the protocol level"
```

This makes coverage auditable and avoids reopening the question of whether one check suffices on every SEP. MUST, MUST NOT, SHOULD and SHOULD NOT requirements, and their RFC 2119 equivalents, need rows, while MAY requirements do not.